**We're doubling our Claude app's test set from 25 to 50 cases, two runs each. Does that halve the uncertainty in the pass rate?**

It narrows it, but by less than half. For a binary pass-rate eval, the half-width of the 95% confidence interval is roughly:

```
1/sqrt(n·reps)
```

Here `n` is the number of test cases and `reps` is how many times each prompt is run. At 2 reps, 25 cases give about ±14 points and 50 cases give about ±10.

Cases and reps multiply together in the formula, so they're two knobs on the same dial and raising either one shrinks the noise. Work out the figure for your own set before settling on a size.